**A teammate's choice in Slack replaces the stored mode**

On Monday an integration stores `{"type": "mention_only"}` for a Slack channel. On Tuesday a person switches that channel to **Respond automatically** in claude.ai, and the stored value becomes `automatic`. Choosing a mode in Slack has the same effect, and Claude Tag read-only mode doesn't prevent either change. The setting that people can overwrite this way is `reply_mode`, part of the Claude Tag API, a beta limited to Claude Enterprise organizations.